**Does testing a Claude app mean adopting new tooling?**

No framework has to be installed, no directories have to move, and test inputs need no prescribed schema. If a project already uses pytest, the eval of its Claude application can be a pytest suite; a CLI or a plain Python script serves equally well where that suits the stack. The direction of fit runs from the eval toward the codebase. Reversing it, so that the project bends around the eval, is the failure mode called mandating a format.